**Output that misses the schema on a model newer than Claude 5.5**

Occasionally a response fails to fit the schema you supplied. For an agent on a Claude message thread (beta), that response is a dead end whether or not the server saved it: its tool calls stay unexecuted, and the conversation restarts in a new create request that omits it and closes with your most recent message. On models later than Claude 5.5, you can recognize the situation from an `error` event, when part of a strict tool call was already streamed, or from the stop reason `schema_enforcement_failed`.